**How to build a terminal progress display for a dream (Python SDK)**

Creating a dream in Claude Managed Agents returns right away while the work continues in the background. A dream is a job that reorganizes a memory store with help from past session transcripts; the feature is in research preview on the Claude API. Expect minutes to a few hours, with the number of input transcripts driving the duration, so a progress display is useful.

**1. Give each `status` a readable label.** There are five values (the field is `Status` in C# and Go).

**2. Refresh with `retrieve`.** `client.beta.dreams.retrieve(dream.id)` returns the dream's current state. Sleep ten seconds between calls and stop once the dream is neither `pending` nor `running`.

```python
import time

LABELS = {
    "pending": "created and queued",
    "running": "pipeline processing",
    "completed": "done, new store is in outputs",
    "failed": "ended with an error",
    "canceled": "run was canceled",
}

while dream.status in ("pending", "running"):
    time.sleep(10)
    dream = client.beta.dreams.retrieve(dream.id)
    print(LABELS[dream.status], dream.usage.input_tokens, dream.session_id)
```

Here `client` is the SDK client and `dream` is the object returned at creation. The SDK adds the `dreaming-2026-04-21` beta header for you.

**3. Read the token count as a sign of activity.** The `usage` object (`Usage` in C# and Go) updates while the dream is `running`, which is why the loop prints `input_tokens`.

**4. Follow `session_id` for detail.** The field is null in the creation response. From `running` onward it names the underlying session in which the pipeline executes, and streaming that session's events reveals in real time what the dream is reading and writing. If you miss the live stream, the transcript survives: the session is archived, not deleted, when the dream ends.